"What should the sessions actually be about?" asks the activities coordinator at a retirement community. Residents have told him that they struggle to order at restaurants with no paper menu, to pay for parking, and to see their grandchildren on screen. He wants a topic list before he books the common room. Senior Digital Skills Class, a plugin in the Claude marketplace by Lex from SigmaStudioz, is meant for hands-on classes for older adults, and its listing names eight topics: phone basics, QR menus, parking and transit apps, wallet passes, store app deals, video calls, photos and scam safety. The residents' three complaints fall under QR menus, parking and transit apps, and video calls. He can compare the remaining five topics with what residents ask for, then choose "Add to Claude" on the listing.